**Halfway through, I realized the report should use quarterly figures. Can I tell the agent?**

My Claude Managed Agents session is already iterating toward an outcome. I assumed it was locked to input until grading finished.

**Answer:** It accepts input. Send a `user.message` event to the session and you can direct the agent's work while it progresses. Such messages are optional, though. An outcome, in the Managed Agents beta, describes the end result and the rubric a grader scores it against, and the agent pursues it on its own. With or without your messages, it keeps iterating until it succeeds or runs out of iterations. Use a message when you have a correction like yours, and otherwise let the session run.